The Claude Marketplace lists Claude-powered agents and products by application. According to Anthropic's September 23, 2026 announcement, a company selling such an agent or product applies to have it listed. Teams can then use a portion of their committed Anthropic spend to buy it. This is one of three listing paths, alongside creating a connector or plugin and joining the Claude Partner Network.